**I passed an environment ID while setting up a Slack channel for Claude Tag and got a 404. A colleague got a 404 with a longer error code for what looks like the same mistake. What's the difference?**

Both codes mean that `settings.environment_id`, the environment Claude's sessions run in, names no Environment within the organization's reach. Set Up Slack Channel in the beta Claude Tag API reports this as HTTP 404 with `environment_not_found` in `error.details.error_code`.

The longer code, `slack_channel_set_up_environment_not_found`, adds one thing: the request had already set the channel up by then. That channel stays set up with every setting unset.

A valid value is an active environment of the organization, starting with `env_`, or a self-hosted runner pool of the organization that every member may use, starting with `ccpool_`.